Two administrators at a publishing house disagree. One says Workspaces are free to choose whether people review their activity; the other believes the company forced one choice last month. Neither kept notes.

The Compliance API settles it. Filtering `GET /v1/compliance/activities` with `activity_types[]=org_workspace_policy_updated` returns updates to the organization's Workspace Policy, and each one may include `human_review`. That field tells whether a Workspace that retains inference data must have human review on or off after the update. The `type` of `human_review` is one of:

- `optional`: a Workspace may have human review on or off.
- `required_enabled`: a Workspace retaining inference data must have it on.
- `required_disabled`: a Workspace retaining inference data must have it off.

The administrators can check `actor` and `created_at` on the same activity to see who made the update and when. `human_review` may be null, and it is present only when the organization is enabled for it.